**Decision guide: recording a variant in design-space-explore**

The design-space-explore skill in Anthropic's Claude for Manufacturing plugin gives every CAD variant one row in a variant manifest, generated or not. These questions determine what Claude records.

**Would the variant change only a parameter that isn't driving the model?** When the skill's parametric check has found a requested parameter that isn't driving, variants that vary only that parameter get `status: skipped`, and `status_detail` points back to `requested_not_driving`. This is not a failure. A skip marks a configuration that was never viable to attempt, whereas a failure is a limitation of the CAD model found at generation time.

**Does a document with the same name and parameter values already exist?** A partial batch, a re-run or a call that executed twice can leave one behind. Generation is idempotent, meaning that repeating it creates no duplicate: Claude reuses the document and records it as `reused_existing` with its reference. With two documents for one variant, the manifest could not say which is authoritative.

**Did the model regenerate without error?** Claude verifies this before recording success. The existence of a geometry is not proof, since a silent failure can produce a shape other than the one the parameters describe. Such a failure is worse than an explicit one because nothing downstream will know to distrust it. A variant that fails is recorded as `status: regeneration_failed`.

**Is the row complete?** It needs these fields:

- `variant_id`, which is stable and traceable to its parameter set
- `parameter_values`, with one entry per parameter in `parameters_varied`
- `status`, which is `generated`, `regeneration_failed`, `skipped` or `hand_authored`
- `properties`, holding what the model could compute
- `source_ref`, which ties every downstream score to the run